# Questions and answers: Resumable Messages stops that carry no token

Resumable Messages, a beta feature of the Claude Messages API (header `resumption-2026-10-08`), uses a resumption token to continue a stopped turn. Not every stop comes with one.

**How does my code detect a missing token?**
At a `max_tokens`, `server_timeout`, or `pause_turn` stop, look in `stop_details` for a `resumption` field whose type is `unavailable`. The spelling varies by SDK. Java and PHP use `stopDetails`, while C# and Go use `StopDetails` and `Resumption`.

**Which requests never get one?**
A compaction request never does. The same is true of a response whose resuming request would not fit in the request size limit or in the context window.

**Does the token itself affect that fit?**
It counts toward the request size limit, and it becomes larger as the incomplete block grows. For that reason it also shouldn't be kept in a size-limited column or header.

**My response was short. Should I expect a token?**
A short response might not get one. Other conditions can prevent a token too, so always check the response.

**Are some requests limited in where they can pause?**
Four kinds can pause only directly after a server tool call or result: requests to a model that can't continue an incomplete block, requests with a strict tool, requests with an output format, and some requests with `stop_sequences`.

**What about batch jobs on Amazon Bedrock?**
On `bedrock-mantle` and `bedrock-runtime`, a request in a batch inference job neither gets a token nor can send one.